**Backslashes in the `content` of an error reply**

Escaped quotes inside a tool reply's `content` show that a JSON object was serialized into a string rather than nested directly. That is the correct form for telling Claude that input from fine-grained tool streaming on the Claude API was invalid:

```json
{"type": "tool_result", "tool_use_id": "toolu_01A09q90qw90lq917835lq9", "is_error": true, "content": "{\"INVALID_JSON\": \"<the unparseable input you received>\"}"}
```

The placeholder in angle brackets is replaced by the text that failed to parse. When a strict tool call's block remains open, the application sends no such reply and omits the call from the following request. The block shown is an error `tool_result` carrying the `INVALID_JSON` wrapper.